**zoom_events_vod_reports:read and zoom_events_vod_reports:read:admin**

`zoom_events_vod_reports:read` ("Zoom Events VOD reports") and `zoom_events_vod_reports:read:admin` ("Zoom events VOD reports") are classic Zoom OAuth scopes for reporting on VOD, meaning on-demand video, in Zoom Events. Each has exactly one associated API in the scopes reference of the Zoom plugin in anthropics/knowledge-work-plugins, and it is the same one for both: Get VOD channel registration report.